An outdated Rust toolchain can give a project the wrong Claude API client. With an old toolchain or an old `rust-version` setting, `cargo add anthropic` may resolve to a 0.0.x version, which is a community crate with an interface unlike the official one. The fix is `cargo remove anthropic`, followed by adding the crate again once the toolchain or `rust-version` has been updated. Check the resulting version number: Anthropic's official beta Rust SDK is `anthropic` 0.1.0 onward.